**Copying a conversation versus launching an in-session subagent in Claude Code**

Claude Code 2.1.212 gave two jobs two separate commands. Launching a subagent inside the current session is done with `/subtask`. Duplicating the conversation into a fresh background session, listed on its own row in `claude agents` and running while the user continues in the original, became the new role of the command that previously launched the in-session subagent, `/fork`.